**Pre-release checklist for a Messages API integration**

Run through these four checks before shipping a service that calls Claude through the Messages API.

**1. Is the model ID supported?** The Messages API supports these IDs, grouped by family:

| Family | IDs |
| --- | --- |
| Fable | `claude-fable-5-2`, `claude-fable-5-1`, `claude-fable-5` |
| Mythos | `claude-mythos-5-2`, `claude-mythos-5-1`, `claude-mythos-5`, `claude-mythos-preview` |
| Opus | `claude-opus-5-6`, `claude-opus-5-5`, `claude-opus-5`, `claude-opus-4-8`, `claude-opus-4-7`, `claude-opus-4-6`, `claude-opus-4-5-20251101` |
| Sonnet | `claude-sonnet-5-6`, `claude-sonnet-5-5`, `claude-sonnet-5`, `claude-sonnet-4-6` |
| Haiku | `claude-haiku-5-5`, `claude-haiku-4-5-20251001` |

**2. Is the platform one where the feature is stable?** Seven platform entries qualify: Microsoft Foundry, Claude Platform on AWS, Amazon Bedrock, Amazon Bedrock (bedrock-runtime), Claude Models on Google Cloud (Anthropic managed), Claude Models on Google Cloud (Google managed), and the Claude API itself.

**3. Are the sampling parameters gone?** Search the code and its configuration for `temperature`, `top_p` and `top_k`, and remove all three. The risk depends on the API version. Before `2026-10-21`, the models that can reject them with a 400 error are Claude 4.7 and later models and Claude Mythos Preview. Starting with `2026-10-21`, every model rejects any of them with a 400 error. Move whatever those settings were meant to achieve into the prompt.

**4. Is the retention status recorded accurately?** Standard API calls that generate Claude responses are eligible for zero data retention (ZDR). The eligibility has an exception, because restrictions apply to Covered Models. Any internal description of the integration should state the eligibility and the restriction together.